The developer of a property-search service keeps two descriptions of each Claude tool's input: a Go struct and a hand-typed JSON schema. They keep drifting apart whenever a field is renamed.

With the Anthropic Go SDK, the schema can be derived from the struct using the `github.com/invopop/jsonschema` package. Fields carry a `json` tag for the name and a `jsonschema_description` tag for the explanation. A generic helper reflects the type and copies the result into `anthropic.ToolInputSchemaParam`:

```go
type GetCoordinatesInput struct {
	Location string `json:"location" jsonschema_description:"The location to look up."`
}

var GetCoordinatesInputSchema = GenerateSchema[GetCoordinatesInput]()

func GenerateSchema[T any]() anthropic.ToolInputSchemaParam {
	reflector := jsonschema.Reflector{
		AllowAdditionalProperties: false,
		DoNotReference:            true,
	}
	var v T
	schema := reflector.Reflect(v)
	return anthropic.ToolInputSchemaParam{
		Properties: schema.Properties,
		Required:   schema.Required,
	}
}
```

The reflector sets `AllowAdditionalProperties` to `false` and `DoNotReference` to `true`. The generated value becomes the `InputSchema` of the tool's `anthropic.ToolParam`.